**Our support bot began with four tools, and each team has added its own since. Now Claude sometimes seems to pick the wrong one. Can the sheer number be the cause?**

It can. Too many tools can confuse the model, so the set of tools in a Claude API request should stay limited and focused. Go through the list and ask which tools this bot's job calls for. A bot that answers order questions probably needs an order lookup and a way to send email, while tools that another team added for unrelated work can come out of its requests. For the tools that remain, use specific names such as `send_email` and write descriptions that say when to call each one. After trimming, test a range of scenarios to confirm that Claude now uses the right tool in each.